More than 20k tokens is the document length at which Claude should be asked to collect evidence before doing the main job. The order matters: verbatim passages come out of the text first, and the analysis or other task follows, so the answer rests on what the document really says. Fewer incorrect or context-contradicting statements (hallucinations) result, although some may remain. This basic strategy goes by the name of using direct quotes for factual grounding.